When Cowork asks for a permission, a new user has to understand the request and know what to check before granting approval. Both points are taught by Anthropic's Customer Success Team in a segment titled "Permissions, demystified," one of four listed topics in the webinar "Building your first workflow with Cowork."